The Spend Limits API gives a Claude Enterprise admin two calls for helping a member who has been flagged as near their cap. `POST /v1/organizations/spend_limits` raises the cap directly by setting a per-user override. `POST /v1/organizations/spend_limit_increase_requests/{id}/approve` applies when the member already has a pending request for a higher limit. Each requires the `write:spend_limits` scope. A third option uses no endpoint: contact the member. The purpose of flagging early is to raise the cap before the member is blocked.